**Q: Some inline comments from `/code-review` come with a fix I can commit and others only describe the fix. What decides it?**

The size and completeness of the fix decide it. In the code-review plugin from anthropics/claude-plugins-official, `/code-review` includes a committable suggestion block for small, self-contained fixes. Larger fixes are handled differently: for 6+ lines, structural changes, or changes spanning multiple locations, the comment describes the issue and the suggested fix without a suggestion block. One more condition applies even to short fixes. The command says never to post a committable suggestion unless committing it fixes the issue entirely, so if follow-up steps are required, no committable suggestion is left. Either way, the inline comment gives a brief description of the issue.